Anthropic's test impact analysis service originally ran as a single process holding state, and Sachin Malhotra drew two design lessons from scaling it in his September 14, 2026 article. The first is to keep state out of the process from the start. The second is to avoid running any critical service as a single instance unless you can measure it and any canary changes. His stated reason is that "CI is evolving too quickly to proceed any other way."